**Q: What value do I set `speed` to for normal speed on Claude Opus 5.6? I have a Go service on the Messages API plus an agent in Claude Managed Agents.**

A: You get standard speed by taking the setting out. The two products keep it in different places:

- **Messages API:** remove `speed` from the request (`Speed` in Go and C#). If the request sends the `fast-mode-2026-02-01` beta header, remove that as well.
- **Claude Managed Agents:** remove `speed` from the agent's `model` object. In Go and C#, that is `Speed` inside `Model`.

Check both during the migration, because `speed: "fast"` returns an error when fast mode isn't available for a Claude Opus 5.6 request.